**A repository's sandbox entry silently does nothing in Claude Code**

No message may appear when Claude Code disregards a repository's Bash sandboxing entry, such as a host in `allowedDomains` or a write path in `allowWrite`. Version 2.1.285 and later ignore such entries under an organization policy that turns on `sandbox.enabled` and either enables `sandbox.network.allowManagedDomainsOnly` or disables `sandbox.allowUnsandboxedCommands`. When the repository truly depends on the entry, take it out of the repository's `.claude` settings file and move it to managed settings.